For months, a social media coordinator has had a reporting request sitting in the engineering queue, and she is unsure whether to keep waiting. Matt Brown, Senior Manager of Influencer Marketing at Zapier, addressed that kind of choice in Anthropic's Q&A about Claude Cowork. When asked whether Cowork changes what it means to be good at the job, he made a prediction: "The marketers who win will be the ones who know what to point the tools at, not the ones waiting for an engineer to build it for them." Brown had used Cowork himself to build a live influencer marketing dashboard on GitHub Pages. His forecast puts the advantage with marketers who can choose the right problem to aim the tool at.